SDK field names for creating a customer-linked Enterprise Frontier Safeguards (EFS) workspace through the Claude Platform Admin API vary by language:

| API field | Java | PHP | C# and Go |
| --- | --- | --- | --- |
| `user_profile_id` | `userProfileId` | `userProfileID` | `UserProfileID` |
| `safeguards_storage` | `safeguardsStorage` | `safeguardsStorage` | `SafeguardsStorage` |
| `transcripts_storage` | `transcriptsStorage` | `transcriptsStorage` | `TranscriptsStorage` |
| `external_key_id` | `externalKeyId` | `externalKeyID` | `ExternalKeyID` |

The first field links the workspace to the customer, both storage fields take the registered bucket, and the last is set only when a customer key was registered.